Aisha, a parent organization admin at an engineering firm, is adding a US login alongside the existing one for the same email domain. She doesn't want a moment when the wrong staff see the new button in Claude.

Order matters when setting up split domains, the beta that lets one domain use several identity providers (SSO applications), for parent organizations enrolled in centralized management on Enterprise plans and Claude Platform.

First, on the **Identity providers** tab, she selects "Add identity provider" and gives it a recognizable name such as "Okta (US)". She connects SSO with "Configure SSO" and SCIM with "Set up directory sync". Next, on the provider's page under **Single sign-on**, she chooses who can sign in with it and whether the sign-in page shows it. Doing this before adding it to the domain means it behaves as intended as soon as users there can use it.